"Upload new version" updates a previously installed custom desktop extension in Claude Desktop without removing and reinstalling it. An Owner or Primary Owner of a Team or Enterprise plan increments the `version` field in `manifest.json` from the currently uploaded version, opens the custom upload pane, selects "Upload new version" from the kebab menu, and uploads the new MCP Bundle (.mcpb) file. The `name` value must stay unchanged, because changing it creates a new custom desktop extension instead of a new version.